Highlights and emphasis get one accent color, and lighter elements get another, in the maritime palette that Anthropic's theme-factory skill calls Ocean Depths. The color for emphasis is `#2d8b8b`, named Teal and labeled "Accent color for highlights and emphasis." The one for lighter elements is `#a8dadc`, named Seafoam and labeled "Secondary accent for lighter elements." Those labels come from `skills/theme-factory/themes/ocean-depths.md` in the GitHub repository anthropics/skills.